**Q: We finished fixing one of the items that the Regulatory Counsel plugin flagged. Am I right that passing `--close` marks it done and attaches some explanation?**

Yes. In the regulatory-legal plugin from Anthropic's claude-for-legal repository, the `/gaps` skill tracks gaps that are flagged and still open. When you run it with `--close` and the gap's identifier, its instructions tell Claude to mark that gap closed with a resolution note.

```
/gaps --close GAP-ID
```

Replace `GAP-ID` with the identifier of the tracked gap. Closing is separate from risk-accepting, which uses `--accept GAP-ID` and sets a different status. The details of the close mode are in the gap-surfacer reference skill, which `/gaps` tells Claude to load before substantive work.